**One finding, two workflows**

A prefix edit discovered while auditing a Claude API harness for mid-task cache-breakers is also a cause of invalidated reasoning on preserved-thinking models like Claude Mythos 5.1, where replayed `thinking` blocks must match the conversation that produced them. Repairing such a break usually improves cache hits too. The cache audit belongs to the `cost-optimize` subcommand of `/claude-api`, while the reasoning repair belongs to `preserved-thinking-migration`. Starting the migration workflow requires no prior `cost-optimize` run.